**Q: For a user-type key in the org listing, where do I read who it acts as and which Workspace it's scoped to?**

Look at the `principal` and `scope` objects. In the example response of the Claude API's List API Keys endpoint (`GET /v1/organizations/api_keys`), a key whose `key_type` is `"user"` includes:

```json
"principal": {
  "type": "user_actor",
  "user_id": "user_01WxYzAbCdEfGhJkMnPqRsTu"
},
"scope": {
  "type": "workspace",
  "workspace_id": "wrkspc_01AbCdEfGhJkLmNpQrStUvWx"
}
```

The principal's `type` is `"user_actor"`, not `"user"`, and the user's ID is under `user_id`. The scope's `type` is `"workspace"`, with the ID under `workspace_id`. These shapes are the ones shown for a `"user"` key, so don't assume that they carry over to other key types.